Claude in Chrome and Claude Cowork work together as two surfaces of a single conversation. In the browser, Claude gathers information and takes actions on web pages. It then carries the results back to Cowork, where it builds the deliverable, the finished piece of work such as a one-page summary. The user describes the task once in Cowork, and both the browser steps and the building of the output follow from that request.